Scratchpad files in Claude Code, the temporary files Claude saves in a per-session directory, last as long as the session's transcript. When the retention sweep deletes the transcript, it deletes the scratchpad too. The `claude purge` command doesn't touch the temp directory that holds the scratchpad. Because that directory sits under the system temp location, your operating system can also clear it, such as on restart. To keep a file, ask Claude to move it into your project.